`minLength` and `maxLength` set string length limits in the `#[Constrained]` attribute of the Claude PHP SDK. In structured outputs, the feature in which Claude's response follows a JSON schema, both are SDK-validated rather than API-enforced. They are dropped from the schema that is sent, so Claude meets them only as text appended to the field's description, and the SDK checks the response against them.

```php
#[Constrained(description: 'Headline for the article', minLength: 10, maxLength: 80)]
public string $headline;
```